**Q: If I set `betas` on my `anthropic_beta_tunnel`, I figure I have to list the tunnels beta myself, and that editing the list will recreate the tunnel. Am I right on both?**

Neither holds. On the Anthropic Terraform provider's `anthropic_beta_tunnel` resource, which manages an MCP tunnel, the value `mcp-tunnels-2026-06-22` is always sent in the `anthropic-beta` header, so you don't need to add it. The optional `betas` argument is a list of strings holding extra values for that header, sent on top of `mcp-tunnels-2026-06-22` and whatever the provider's own `betas` setting contains.

As for edits, a change that touches only the `betas` list updates the resource in place. The tunnel is not replaced, unlike what happens when `display_name` changes.